**Before I standardize the model strings in our config files, what should I read on how Claude model naming and versions work?**

Read "Model IDs and versioning" on Claude Platform, at https://platform.claude.com/docs/en/about-claude/models/model-ids-and-versions. It explains how model IDs (the strings that identify a model), aliases and pinned snapshots work, so all three topics are handled together.

As you tidy the config, note that one model's ID can vary by platform. Claude Fable 5.1 is `claude-fable-5-1` on the Claude API, Microsoft Foundry and Claude Platform on AWS, `anthropic.claude-fable-5-1` on Amazon Bedrock, and `global.anthropic.claude-fable-5-1` on Amazon Bedrock (bedrock-runtime).